# How to review a Managed Agents session after it stops

A Claude Managed Agents session can be examined after the work ends, because sessions are stateful and their transcripts persist until you delete them. The session viewer in the Claude Console is always on for Managed Agents. It is in beta for all models on the Claude API and Claude Platform on AWS, and Managed Agents requires the `managed-agents-2026-04-01` header.

1. **Read the totals.** Find the latest `session.usage` event in the event history. It holds a cumulative snapshot matching the session object's totals: the `usage` object, plus `budget` if the session has one. C# and Go name these `Usage` and `Budget`.
2. **Check for a budget pause.** A session budget is a hard dollar limit enforced at public list rates. The platform prices the session continuously and, once list cost reaches the cap, pauses every thread ahead of its next model request. If no budget was set and spend matters, use one next time rather than polling usage and stopping the session yourself.
3. **Look for errors.** Sessions report them as `session.error` events.
4. **Inspect tools.** The **Tools** tab of the viewer's Inspector panel shows failures per tool, and these often explain unexpected behavior.
5. **Improve the next run.** Logging instructions in the system prompt get the agent to summarize its actions and findings.

**Data handling.** Managed Agents isn't eligible for zero data retention (ZDR), apart from self-hosted Managed Agents under Legacy ZDR. It isn't eligible for HIPAA either, and that covers every sub-feature. The applicable endpoints are `/v1/agents`, `/v1/sessions` and `/v1/environments`.